**Finding out which marker ended the output**

A game developer, Mateo, generates dialogue for non-player characters. He gave Claude two custom end markers, one for the end of a line and one for the end of a scene, and needs to know which of them ended a given reply so the game can react.

The beta Claude Messages API (POST `/v1/messages`) reports this in two response fields. `stop_reason: "stop_sequence"` means the model generated one of the request's custom `stop_sequences`. The separate `stop_sequence` field is then a non-null string naming the one that was generated.

```json
"stop_reason": "stop_sequence",
"stop_sequence": "END_SCENE"
```

Here `END_SCENE` is Mateo's own marker. His code checks `stop_reason` first and then branches on the string in `stop_sequence`. The field's type is string or null, so he should not assume that it holds a value on every response.